**My PayPal export has headers that look nothing like `Name` or `Amount`. I assume Claude will check with me about which column is which?**

Yes, that is what the instructions call for. The tax-season-organizer skill in Anthropic's small-business plugin lists the columns it expects in uploaded CSVs and notes that names vary by export. If the columns in a file don't match the expected names, the skill tells Claude to ask the user to identify two of them: the payee name column and the amount column. For a PayPal file the expected headers are `Name`, `Type`, `Amount`, `Date` and `Transaction ID`, so with different headers, be ready to point out which column shows who was paid and which shows how much.